**Programmatic access token for the Claude Tag Snowflake connector**

A programmatic access token is the credential the Claude Tag Snowflake connector uses. An admin generates it in Snowsight, Snowflake's web interface, under **Governance & security** and then **Users & roles**, for the dedicated Snowflake user created for the agent. By default these tokens expire after 15 days, so the admin should plan to rotate the credential.